**Q: I'm new to agents and we have zero evals. Is there a Claude skill that helps write them?**

The `/claude-api build-eval` skill, one of Anthropic's Claude API skills, can help create them. An eval is a set of test tasks used to measure how well an agent performs. The skill fits two jobs: a first end-to-end eval set owned by the central team, or the small evals that each team ships along with its own skill. Those two uses match the structure that Anthropic's October 22, 2026 article on folding subagents says it has seen work, with one shared set held centrally and smaller sets shipped per skill. According to the same article, even 10 golden examples are enough to start.